**Q: So I got `query()` working in the Python Agent SDK, which is great, but `print(message)` dumps whole objects at me. I just want the words Claude wrote. How do I dig those out?**

Filter by type at two levels. In the Claude Agent SDK for Python, first check that the message is an `AssistantMessage`. Then loop over its `content` and keep the blocks that are a `TextBlock`, whose `text` attribute holds Claude's words. Both classes are imported from `claude_agent_sdk`.

```python
import anyio
from claude_agent_sdk import query, AssistantMessage, TextBlock

async def main():
    async for message in query(prompt="Hello Claude"):
        if isinstance(message, AssistantMessage):
            for block in message.content:
                if isinstance(block, TextBlock):
                    print(block.text)

anyio.run(main)
```

Any message that isn't an `AssistantMessage`, and any block that isn't a `TextBlock`, is skipped by the two `isinstance` checks, so only text is printed.